Setting up Vertex AI and sending a request to Claude are taught at the very start of Claude Academy's course "Claude with Google Cloud's Vertex AI". The same opening stretch explains API access, conversations that run over multiple turns, system prompts, temperature, streaming of responses, control of model output and structured data. All of these lessons belong to the module named "Accessing Claude with the API".